# Troubleshooting: Claude's POST requests stopped after a Claude Tag allow entry

**Applies to:** Claude Tag bundles managed through the Claude Tag API (beta, Claude Enterprise plan).

**Symptom.** Claude could send `POST` requests to a host from a Slack channel. Someone added an allow domain entry for that host to a bundle attached to the channel, and the `POST` requests no longer work.

**Cause.** A domain entry allows or blocks requests to a host, and an allow entry can take access away. When the channel's environment already allows the host, the entry limits Claude to the methods and paths in the entry. An allow entry that names only `hosts` defaults to `GET`, `HEAD` and `OPTIONS`, port `443`, and every path, so `POST` is left out. Block entries have different defaults: every method, every port and every path.

**Diagnosis.** List the entries with `GET /bundles/{bundle_id}/domains`, or read one with `GET /bundles/{bundle_id}/domains/{id}`, and inspect `match`. It always has `hosts`, where `*.example.com` covers the subdomains of `example.com`. The optional fields are `methods` for HTTP methods, `ports` for port numbers and `path_patterns` for regular expressions such as `^/docs/`.

**Fix.** Either update the entry with `POST /bundles/{bundle_id}/domains/{id}` so that `methods` includes `POST`, or remove it with `DELETE` on the same path. An entry that permits `POST` looks like this:

```json
{
  "match": {
    "hosts": ["tickets.example.com"],
    "methods": ["GET", "HEAD", "OPTIONS", "POST"]
  },
  "action": {"type": "allow"}
}
```

A `domain_read_only` error means that the change has to be made in claude.ai. Take care with the URL: `/bundles/{bundle_id}/credentials/{id}` accepts the same `GET`, `POST` and `DELETE` requests, and deleting a credential also deletes its secret for good.